**Tool count of the CoinDesk Data & Indices Connector**

The CoinDesk Data & Indices Connector names 24 tools on its Claude marketplace listing. They fall into five groups: six for spot markets, two for indices, nine for futures, six for options and one for news. Every tool name begins with `fetch_`. The list opens with `fetch_spot_instruments` and closes with `fetch_news`.